**Q: What's `TRES_WALLET_UPLOAD_CONFIRMED:` for? Does it trigger the upload immediately?**

It triggers a last check, not the upload. In Step OC-6 of the `tres-wallets-upload` skill, from the TRES Finance plugin for Claude Code, Claude is told that on receiving `TRES_WALLET_UPLOAD_CONFIRMED:` it should parse the JSON payload and present a plain-text summary of the wallets per network:

```
About to upload N wallets to Tres Finance:
- 3 ETHEREUM wallets
- 2 SOLANA wallets
- 1 TEZOS wallet (will update existing)

Shall I proceed?
```

Claude is then instructed to wait for explicit confirmation from the user, such as "yes", "confirm" or "go ahead". The batch upload is the following step, OC-7.